Suppose a developer on the Claude API wants tool calls to run inside their own application but does not want to invent a tool name, write a schema or design how Claude should use the tool. Anthropic has already defined all three for certain tools and left only the execution to the developer's harness, the code that receives and performs Claude's calls. Tools with this arrangement are called client-side tools, and bash, text editor and memory belong to the group.